Mateo, a student porting a serializer for a course project, needs to tell a plain dictionary-like object from any other object in TypeScript, the way Python does with `isinstance(x, dict)`.

The difference report for run1-toml, in which Anthropic's code-migration-kit-with-claude-code ported toml 0.10.2's `encoder.py` to TypeScript, judged two approaches to `isTable` in row 11. Translation B, the scratch baseline, used a prototype check, which the report records as:

```ts
proto === Object.prototype || null
```

Class instances then became leaf values and were stringified, as in Python. Translation A, the rulebook-guided version, used an exclusion list: any object that was not an array, null, a tz class or a `CommentValue` counted as a table. As a result, A recursed into arbitrary class instances as tables. The verdict was "native right", meaning that B's independent answer won as the faithful translation of `isinstance(x, dict)`.